**I'm reviewing a colleague's Claude Tag audit job before we rely on it. What blind spots should I expect even if the code is perfect?**

An audit through the Claude Tag API (beta, Claude Enterprise organizations only) has five gaps:

1. Targets of a Bundle, a named set of access such as connectors and repositories, show only channels and workspaces.
2. Bundles that Claude Tag manages aren't listed.
3. Slack channels that aren't set up aren't listed, and they follow their workspace.
4. Enterprise Grid workspaces that aren't set up aren't listed.
5. Channels shared across Grid workspaces can differ from the response. Claude might use only your Slack defaults there, which are the organization-wide values set in claude.ai.

Checking claude.ai addresses the first and fourth gaps.